# Decision guide: choosing a Claude Science plugin for genes, proteins, and molecules

Claude Science is a set of plugins that you turn on in Claude. The eight plugins below all belong to the **Claude Science: Life sciences** set. Start from the kind of work you have, then check that the resource you need is listed.

**You want published papers or preprints.** Choose Biomedical literature, which covers PubMed and bioRxiv.

**You want to look up a gene or a protein.** Choose Gene and protein lookup. It covers Alliance of Genome Resources, Antibody Registry, Ensembl, Ensembl BioMart, Europe PMC, Human Protein Atlas, InterPro, MyGene.info, Ontology Lookup Service, QuickGO, and UniProt.

**You want a protein's structure.** Protein structure covers AlphaFold DB, EMDB, and RCSB PDB.

**You want to design a protein sequence.** That work belongs to Protein design, which uses ProteinMPNN, SolubleMPNN, and LigandMPNN.

**You are studying a compound.** Small molecules covers BindingDB, ChEBI, ChEMBL, PubChem, Rhea, and ZINC22.

**Your question is about human genetics.** The Human genetics plugin covers BioBank Japan, ClinGen, FinnGen, gnomAD, and GWAS Catalog.

**Your question is about cancer genomics.** The Cancer genomics plugin covers cBioPortal, CIViC, ClinicalTrials.gov, and PubMed.

**Your question is about how genes are regulated.** Gene regulation covers JASPAR, Rfam, UCSC Genome Browser, and UniBind.

Two placements are easy to get wrong. Europe PMC sits in Gene and protein lookup rather than Biomedical literature. UCSC Genome Browser sits in Gene regulation, while Ensembl sits in Gene and protein lookup.